Raúl teaches high-school chemistry. His lesson-planning chats arrived on his new computer without their handouts, so he made a fresh export on the old one, saved what he needed, and deleted the incomplete chats. Now he wants them back and worries about the rest of his work.

In Claude Desktop on third-party (3P), the final step is to import the new export file and click **Import as my own**. The deleted chats and tasks return with their files. If both devices run Claude Desktop 18.19841.0 or later, the import also brings the designs and slide decks in that file, in the state they had on the old device at export time. Edits made on the new device don't return.

Deleting only the incomplete sessions and reimporting leaves his other sessions, projects, and scheduled tasks in place.